**Moving a design studio to a bigger plan without losing its work**

Priya runs operations at a design studio whose staff have a year of client conversations and shared projects in Claude's Team plan. She has started a spreadsheet of members and roles, expecting to re-create everything in a fresh account.

The spreadsheet is unnecessary. Anthropic recommends keeping the same Team organization and following the upgrade path that turns it into an Enterprise organization. A same-organization upgrade retains:

- all chat history and conversations
- projects and shared content
- user memberships and roles
- some of the Team organization's settings

Only some settings carry over, so Priya should still look at the configuration afterwards. If she created a brand new Enterprise organization instead, she would have to set up everything from scratch.